No automatic shutdown of a Claude Managed Agents webhook endpoint is permanent. Whether a redirect, a non-public IP address or a sustained run of failed deliveries caused it, the Console can undo it. What cannot be recovered through webhooks is the set of events emitted in the meantime, so an application that needs those transitions lists or fetches the affected resources. To learn which of the three triggers fired and what to fix first, read the endpoint's `disabled_reason`.